**I accidentally ended Claude Code's supervisor process from outside Claude Code on my Mac. Are my background sessions gone?**

You have roughly a minute. On macOS and Linux, background sessions stop if the supervisor, the service that hosts them, goes away and no new supervisor connects within about that time. Start a new one from your shell:

```bash
claude agents
```

That command also opens agent view, which is in research preview. If the minute has already passed, the sessions have stopped, but their saved conversations remain on disk, and attaching or replying to a session restarts it from its saved conversation.